Someone who has Bloomreach Marketing and Search accounts and wants Claude to work with them can find a plugin for this in the Claude marketplace. Commerce intelligence, marketing, analytics, and search are the four areas that it exposes, and the marketplace listing presents it as Bloomreach's layer for doing so. The plugin is named Loomi Connect.